# Comparing the Approval-Based Skills in Appointment Booking for GoHighLevel

Appointment Booking for GoHighLevel is a MakeBox plugin found in the Claude marketplace. Its listing says that it shows the user's GoHighLevel week, finds free times, and books, moves or cancels appointments "after you approve." The listing adds confirming tomorrow's visits, listing no-shows and blocking time off in calendars. Four of the plugin's skills carry the words "after approval" in their descriptions, and they differ in what waits on that approval.

| Skill | What happens after approval | Other stated details |
|---|---|---|
| `book-appointment` | An appointment is booked in a GoHighLevel calendar. | The customer can be existing or new. |
| `move-or-cancel-appointment` | An appointment is moved to another time or cancelled. | A free time is checked first. |
| `block-time-off` | Hours or days are blocked, or a block is changed or removed. | Nobody can book the blocked time. |
| `confirm-visits` | A short confirmation text is sent to customers who have not confirmed. | The skill also checks which coming appointments are confirmed and reads what customers answered. |

Three of the four alter the calendar itself. Booking adds a visit, moving or cancelling changes one that already exists, and blocking takes time out of reach, which suits requests about closing, taking time off, being away, a vacation or a holiday. With `confirm-visits`, the approved action is a text to customers.